**Inspecting or changing a service account's membership in a workspace**

Two identifiers locate a service account workspace member in the Claude API, as in `/v1/organizations/workspaces/{workspace_id}/service_accounts/{service_account_id}`. Before calling that path, obtain an `org:admin`-scoped OAuth access token by running `ant auth login --scope org:admin` or through a workload identity federation rule, since an Admin API key is refused there. Retrieval is done with `GET` under the name Get Service Account Workspace Member, and changes are sent with `POST` under the name Update Service Account Workspace Member.